A legal engineer inspecting a fresh machine finds a blank outline file inside the plugin's own folder, while the folder for the finished settings doesn't exist yet. She asks which file matters and whether she must create folders by hand.

In the ai-governance-legal plugin of Anthropic's claude-for-legal repository, the cold-start-interview skill uses two separate locations. The template structure lives here and serves as the section scaffold:

```
${CLAUDE_PLUGIN_ROOT}/CLAUDE.md
```

The completed practice profile, which records the team's AI governance practice, is written to the config path:

```
~/.claude/plugins/config/claude-for-legal/ai-governance-legal/CLAUDE.md
```

The skill tells Claude to create parent directories as needed when writing there, so she does not have to prepare the folder. The template supplies the sections, and the config file holds her team's answers.